Following the quickstart's session steps on a Kubernetes deployment of self-hosted Claude Managed Agents takes one substitution. Where the quickstart starts a session in `compose-sandbox`, name the environment that the Helm charts created, which is `default`. The dispatcher gives the session its own sandbox pod in the `cma` namespace. That pod is short-lived: under the default settings it is gone roughly 5 minutes after the agent ends its turn. Until then, `kubectl -n cma get pods` lists it next to the dispatcher.